Seven operations tagged Knowledge Management and five tagged Report add up to 12 endpoint operations, and these use only 9 path templates, since some paths accept several HTTP methods. Those coverage figures, with their 2 tags, are what the partner-built Zoom plugin for Claude records in its reference file `virtual-agent.md`, and the API they describe is the Zoom Virtual Agent API.